Prompt migration to Claude Opus 5 includes deleting three kinds of instruction that were written for prior models. The first is verification steps, such as "include a final verification step for any non-trivial task" or "use a subagent to verify." The second is re-check requests, such as "double-check your answer" or "re-verify before responding." Claude Opus 5 already verifies and corrects its own work, so both kinds only add cost. The third matters when thinking is disabled: any system prompt rule that tells the model not to think or not to reason should go, because it increases the leakage of internal XML tags into the visible response.